**`compliance_review_case_responded` (Claude Compliance API)**

`compliance_review_case_responded` is an activity in the feed at `GET /v1/compliance/activities`. It records that a customer's response closed a review case through the Compliance API. `case_id` is the ID of the closed case and carries the prefix `rvc_`. `determination` is the customer's conclusion on the case as a whole: "no_violation", "violation" or "unspecified". That field is optional and is null when the response has no conclusion.

```json
{
  "type": "compliance_review_case_responded",
  "case_id": "rvc_...",
  "determination": "no_violation"
}
```

The excerpt leaves out `actor` and the other common fields.